**How to write integration tests for model switches with preserved thinking**

These steps build a test suite for a client that replays `thinking` blocks to the Claude API and sometimes changes models between turns. The expected results reflect behavior as of 2026-09-03 and should be rechecked against Anthropic's Preserved thinking page.

1. **Choose model pairs.** The switching rules were observed on the Claude API with `claude-opus-5`, `claude-opus-5-5`, `claude-fable-5` and `claude-fable-5-1`, so pairs drawn from these four stay within observed behavior.

2. **Run every case twice**, once with `prefix_mismatch_behavior` set to `"error"` and once with `"drop_block"`. This setting belongs to the prefix check, which tests whether the conversation before a replayed block is unchanged. The observations covered both modes.

3. **Cover four scenarios and expect HTTP 200 from each:** an upgrade, a downgrade, a round trip (away to another model and back), and a downgrade combined with an edit to the history. The expected status is the same in both modes.

4. **Add a case that changes only `model`.** Assert that no prefix failure occurs. The request's `model` field lies outside the conversation record that a block's `signature` covers, so changing it does not count as an edit.

5. **Do not write a test that expects `"error"` mode to catch an unreadable block.** That mode makes history edits loud. The separate model check, which asks whether the current model can read blocks from the producing model, offers no error setting and drops such a block instead of rejecting it. A status-code assertion cannot tell whether reasoning was lost on a switch.